The root-cause-capa skill in Claude for Manufacturing blocks three outputs when a nonconformance report (NCR) cites no requirement: the 8D corrective action report, the customer pack and the redaction diff. It points back to the ncr-writeup skill, reasoning that nonconformance is always against a requirement. The investigation itself still proceeds, producing ranked candidates and an evidence appendix that are labelled draft and blocked from the 8D.